So that all skills in Anthropic's privacy-legal plugin share one understanding of the team's practice, that practice is recorded in a single file, `~/.claude/plugins/config/claude-for-legal/privacy-legal/CLAUDE.md`. Its layout comes from a template located at `${CLAUDE_PLUGIN_ROOT}/CLAUDE.md`, and any parent directories that do not exist are created along the way. A summary and an offer of a first task follow the write. These steps are the job of the cold-start-interview skill in the claude-for-legal repository.